Checks that engineers run by habit can be missing from a drafted reference. The invented web-shop team in Anthropic's On-Call Kit example discovered that its webhook-lag playbook omitted queue-consumer restarts, and fixed it through a pull request adding a correlation-table row marked `seen 2×` to show provenance. Later the alert-watch routine moved to the live threads, though the team chose to keep humans in charge of paging for longer. The gap surfaced during the kit's shadow period, when Claude's diagnoses went to a review channel.